**I've built an app with Claude and now I need to get it onto Amazon's cloud. Is there a plugin for that?**

Yes. Deploy on AWS is a plugin listed in the Claude plugin marketplace, and it deploys applications to AWS (Amazon Web Services). Its listing names three things that come with the deployment: architecture recommendations, cost estimates and IaC deployment. IaC stands for Infrastructure as Code, meaning that cloud resources are defined in code files. The plugin recommends AWS services for the application, estimates their monthly cost, generates the infrastructure code and executes the deployment. To use it, the AWS CLI needs to be set up with configured credentials.